At a planning meeting for a real-estate listing writer, someone proposes applying for Claude Mythos 5, guessing from the name that it is a bigger version of Claude Fable 5 with more room for long prompts.

It would bring no extra room. Claude Mythos 5 shares Claude Fable 5's specifications and pricing, including the 1M-token context window, 128K max output, and $10 input / $50 output per million tokens. What sets it apart is purpose and access. It is offered separately for defensive cybersecurity workflows, and only organizations verified through Anthropic's verification programs, such as the Cyber Verification Program, can use it.

Writing listings is not defensive cybersecurity work, so the team stays in the Fable line: either Claude Fable 5 (`claude-fable-5`), now a legacy model, or Claude Fable 5.2, the current Fable model.